The monthly marketing report template in the performance-report skill of Anthropic's marketing plugin is the standard stakeholder report, and it has seven parts in this order:

1. Executive summary, 3-5 sentences long
2. Key metrics dashboard, a table with month-over-month (MoM) and target comparison
3. Channel-by-channel performance summary
4. Campaign highlights and results
5. What worked and what did not, with hypotheses
6. Recommendations and next month's priorities
7. Budget spend vs. plan